A site reliability engineer is asked how Claude Code is doing across the company. So far her answer has come from a quarterly survey that half the developers skip. She wants real data, and her vice president wants something to look at that does not depend on her compiling a report.

Claude Code offers two things here. Monitoring uses OpenTelemetry, so that is the technology she should plan her monitoring work around. An analytics dashboard is also available, and she can explore it for the vice president's request. Claude Academy's AI-native SDLC playbook pairs monitoring and the analytics dashboard as one step in the controls a platform team rolls out. That step falls, in rough order, after enterprise network configuration and before the Compliance API.